**Q: Are the block types in the k12-lesson-differentiation skill's `differentiation.json` layout instructions?**

They are a content inventory, not a layout. In Anthropic's k12-lesson-differentiation skill, `workspace` means "room to write here", `fill_table` means students fill in a grid, and `fill_in` marks a blank in a sentence. What happens next depends on the output path. The Word path renders `differentiation.json` block by block. On the other paths, Claude Docs and Design pages are made from the file, and on the canvas Claude renders each block however serves the page. Jobs that the Word renderer does by itself, such as sizing writing space and setting row heights, fall to Claude there.